Three housekeeping tasks in the TRES Finance plugin for Claude Code each have a dedicated skill. Sending feedback on the plugin through MCP (Model Context Protocol) is done with `tres-request-skill-update`. Managing organization and platform settings, likewise over MCP, falls to `tres-settings-management`. Checking the headers of a bulk transaction CSV file is handled by `tres-upload-tx-header-validation`.